Rafael, a cloud integration engineer, is adding a new subclass of the main client to anthropics/anthropic-sdk-csharp, the official Anthropic SDK for C#. He needs a checklist of what reviewers expect it to contain.

The repository's own rules in REVIEW.md call a class deriving from `AnthropicClient` a platform client. One that lacks any of the following is reported as Important:

- `ShouldAutoResolveCredentials => false`
- a `WithOptions` override that returns a new instance of the same class, built with the same credentials
- `BackendAdaptationHandler` and `OpenTelemetrySource` set in both the public constructor and the private constructor that `WithOptions` calls

The last item involves two constructors. If Rafael sets `BackendAdaptationHandler` and `OpenTelemetrySource` only in the public one, the class still falls short, so he sets both in the private one as well.